Anthropic's AI use policy template gives a nonprofit adopting Claude a starting point for its written rules, and a Google Docs version exists for organizations that don't have a Claude account yet. For a fuller document, NTEN's AI for nonprofits resource hub has two downloadable policy templates, one from NTEN and one from ANB Advisory Group, plus community examples. Most organizations with fewer than 50 staff won't need more than one page. Larger organizations usually begin from one of the templates on the NTEN hub.